**Worked example: one finding in Claude Security, from detection to fix**

This hypothetical case follows the behavior that Anthropic described for Claude Security on October 21, 2026. A team keeps its client and its backend in separate repositories and has added both to one Claude Security project.

*Detection.* The backend trusts input that the client was supposed to validate. The issue lives between the two services, and Claude can catch it because a single project can hold multiple repositories.

*Reading the finding.* The reported issue, called a finding, arrives with a severity rating judged against the project's threat model, which Claude Security uses to decide what is worth flagging. It also explains how an attacker could reach the vulnerable code, and it may include a diagram of the attack path. The team uses this to put reachable issues first.

*Fixing it.* Claude Security is available as an MCP connector in Claude.ai and Claude Code. An engineer pulls up the finding, asks Claude about it, starts the fix, and marks it resolved, all in the same session.

*An alternative route.* Suppose the team had instead fixed the backend in a separate process. Claude Security checks open findings against the code that changed, so it would mark this one fixed when the fix landed. The same check applies to fixes made in Claude Code.

*Recurrence.* Should Claude Security find the same issue again later, the finding reopens automatically.